A pasted token left in shell history is what a telehealth scheduling team's engineer hopes to avoid while moving a Helm install to the right connection with Claude. For a Claude Enterprise MCP tunnel whose connect token isn't on the correct tunnel's page, an Owner supplies a new token, and it goes into a new Kubernetes Secret through a prompt.

First, the engineer records the old Secret's name from `tunnel.connectTokenSecret`. Then this command creates the new Secret:

```bash
(
  printf 'Connect token: '; read -rs TOKEN; echo
  [ -n "$TOKEN" ] && printf %s "$TOKEN" |
    kubectl -n mcp-tunnel create secret generic "tunnel-connect-$(date +%Y%m%d%H%M)" \
      --from-file=connect-token=/dev/stdin
)
```

`kubectl` prints the name of the Secret it created, and the engineer sets `tunnel.connectTokenSecret` to that name. An install with another install name uses it in place of `mcp-tunnel`.